**How to record a sourcing decision with the supplier-quote-request skill**

In the Claude for Manufacturing plugin, a bid that meets all four readiness prerequisites (cost, supplier approval, delivery, and technical and quality terms) is *ready for buyer review*, and any other bid is *provisional* with its open items named. The buyer's approval is a separate, fifth thing. It is recorded only when given and never serves as a prerequisite for itself. Once the buyer states a decision, the supplier-quote-request skill has Claude take these steps.

1. Ask for a name if the buyer gave none. The `decided_by` field holds the name exactly as given, without verification.
2. If the buyer went against the recommendation, record that without argument. Set `follows_recommendation: false` and include the buyer's reason if one was offered.
3. Write the selection record: who decided, when, which bids were on screen and which suppliers had not responded.
4. Fill `decided_at` with the current time and its zone. When the buyer has given a date that the session clock disagrees with, use the buyer's date and say that the time of day is not known.
5. Show the record in the reply as a short summary table with `decided_by` and `decided_at` under those names, in addition to saving the full record.
6. Say what the record is and is not, as in the skill's example: *"Recorded: Example Finishing, decided by Dana Whitfield, 27 Oct 10:05. No purchase order has been raised and nothing has gone to any supplier."*
7. Set the status to `decided` in the `## Sourcing events` block on the Open work page, and save the record there as `sourcing/<event-id>/decision.txt`.

Award and regret notes are drafted only on request, one per supplier, and each passes through the outbound check. A regret note never carries the winning price or name.